**Q: Max number of usage tags in Claude Desktop?**

The limit is 64 tags as of Claude Desktop v20.24353.0 (2027-01-05), which raised it from 16. The managed configuration setting is `usageTags`, and it is in beta.

Going past the old limit is risky if some devices run an earlier version. With more than 16 tags configured, older versions offer no tags at all, and they can block WSL (Windows Subsystem for Linux) sessions. In an organization with mixed versions, staying at 16 tags or fewer avoids both problems until every device has v20.24353.0 or later.